Amara administers Claude Enterprise for a university research office. She doesn't want to revisit the grant-writing team's effort setting every time guidance changes, but she also wonders why the levels on offer looked different when she tried another model.

In a custom role's Models tab, the effort level dropdown under Default model gives two kinds of choice. "Use Anthropic's recommended default effort" applies Anthropic's recommended level for the role's default model and updates automatically when recommendations change, which suits Amara's wish to leave it alone. Alternatively, she can pick a specific level from the list. The list varies because available effort levels differ by model, and some models don't support effort level settings at all. After choosing, she clicks "Save changes." The role applies only to members whose role is set to "Custom."